Creating a memory store and then attaching it to a session feels like one workflow, but Claude Managed Agents treats the steps as two types of call with separate beta headers. Mixing them has a cost: a memory store request that arrives with both headers fails with a 400. The attachment step is a session call, so it is sent under `managed-agents-2026-04-01`. Requests aimed at the store itself, a public beta feature, are sent under `agent-memory-2026-07-22` without the other header.